A freelancer, Dmitri, needs two small utilities while extending the Anthropic SDK for TypeScript, one function and one type. Each looks short enough to retype at the top of the file he is editing, and he wonders whether anyone would mind.

Reviewers would. `REVIEW.md` in the anthropics/anthropic-sdk-typescript repository has a part called "This repository's own rules", which governs the review of hand-written code. It says to report as Important, as well as functional bugs, a local copy of either of two things. One is `promiseWithResolvers`, which lives in `src/internal/utils/promise.ts`. The other is the `Simplify` type, which lives in `src/lib/internal/types.ts`.

Those turn out to be the very utilities Dmitri was about to retype. He removes his private versions and uses the existing ones, taking `promiseWithResolvers` from `src/internal/utils/promise.ts` and `Simplify` from `src/lib/internal/types.ts`.